**Connectors bundled in Claude plugins**

Connectors link Claude to services like Google Drive, Gmail, Slack, and DocuSign. A Claude plugin can bundle them, so the right services are set up for a workflow without the user connecting each one. In Claude Cowork, connectors reach external services through Anthropic's cloud and not through the user's local network. As a result, a custom connector has to point to a server that is reachable over the public internet from Anthropic's IP ranges.